After several hours on a data pipeline, an analyst's Claude Code conversation has grown very long. She wants to know what is taking up the room and to get some back. She also has a quick unrelated question that she would rather keep out of the thread.

Claude Code offers a command for each need. `/context` shows what is filling the context window, so she can see where the space went. `/compact` summarizes the conversation to free space, which suits her because she is still in the middle of the same task.

For the unrelated question she uses `/btw`. It is meant for a side question that shouldn't add to the conversation history, so the aside stays out of an already crowded conversation.